**Device authorization grant for Claude account sign-in (Claude for M365)**

The OAuth 2.0 device authorization grant, defined in RFC 8628, is how the Claude for M365 Office add-ins sign in a user who has a Claude account. The add-in asks `claude.ai` for a one-time sign-in code, shows it in the task pane, and sends the user to `claude.ai` in the browser. It waits for the user's approval there, then gets its access and refresh tokens straight from the `claude.ai` token endpoint. No redirect is involved, so no authorization code or token passes through `pivot.claude.ai` during this sign-in, and the user pastes nothing back.